**Q: I maintain a plugin, and a customer asked whether their staff could skip the sign-in page when using it from Claude. My understanding is that my side has to support this. Correct?**

That's correct. The feature is Claude's plugin auto-connect, which Anthropic announced in beta on November 3, 2026, and developers building plugins can add support for it. Admins see it as the Claude-issued option under Managed authorization in a connector's settings. The requirement on your side is that your plugin's MCP server accepts Claude as a trusted issuer. Once it does and an admin on an eligible Team or Enterprise plan has set the plugin up, members with a matching email connect when they log in to Claude, without a sign-in page or re-authorizing.